The Design plugin is a design productivity plugin that Anthropic publishes in its GitHub repository `anthropics/knowledge-work-plugins`. It was designed primarily for Cowork, Anthropic's agentic desktop application, though it also works in Claude Code. Its help covers six areas of a design team's work: design critique, design system management, UX writing, accessibility, research synthesis and developer handoff. Any design team can use it, either standalone with its own input or with Figma and other tools connected.